STEP export in Claude 3D Builds, used to open a design in other computer-aided design (CAD) programs, includes the design's shapes but not its feature history. Meshes, such as scans and sculpted figures, can't be exported as STEP. A STEP export can also keep a little data from a deleted part, so share an STL or 3MF file instead if that part is confidential. 3D Builds is in beta on Pro, Max, and Ultra plans.